An organization's Claude Team or Enterprise plan can't be charged or used by an outside app just because a member signed in to that app with their Claude account. For an owner asking whether such a sign-in lets the app bill the plan, the answer is no. This holds for the beta feature known as signing in to other apps with Claude.